**A guard named one way and specified another**

An exclusion list cannot tell whether a value is a plain object, because it misclassifies any class left off the list. During the toml 0.10.2 migration, inventory rows used the words "plain-object guard" yet defined the check as "not a tz.ts class instance". The rulebook-guided port, Translation A, ended up with a faulty `isTable`. Data produced by the decoder never triggers the fault, but data supplied by a user is handled wrongly. The run1-toml difference report in Anthropic's code-migration-kit-with-claude-code recorded this inventory gap and queued it as Amendment 6.